**Q: New to Claude Code here. People keep telling me to set up a status line, but what would I actually get out of it?**

The Claude Code status line is a persistent bar at the bottom of the interface that displays the output of a shell script you choose. It is useful in four common situations:

- You want to watch how much of the context window you have used while you work.
- You need to keep track of what a session costs.
- You run several Claude Code sessions and need to tell them apart.
- You want the git branch and status visible at all times.

One status line can cover several of these needs. A multi-line layout, for example, can show the model name, directory and git branch on the first row, and a context usage bar with cost and duration on the second.